An old Claude API integration might still name Claude 2 or Claude 2.1 (`claude-2.0`, `claude-2.1`), which were retired on July 21, 2025. Another might call Claude Opus 3 (`claude-3-opus-20240229`), gone since January 5, 2026, Claude Opus 4 (`claude-opus-4-20250514`), gone since June 15, 2026, or Claude Opus 4.1 (`claude-opus-4-1-20250805`), gone since August 5, 2026. For any of these five IDs, the Messages API now answers with a 404 `not_found_error`. The fix that Anthropic recommends is the same each time: change the model ID to `claude-opus-4-8`.